**Code Simplifier (Claude plugin marketplace)**

Code Simplifier is a plugin listed in the Claude plugin marketplace on claude.com. Its listing describes it as an autonomous agent that refines and simplifies code, with three stated goals: clarity, consistency and maintainability. The listing attaches one condition to that work, which is that the agent preserves all of the code's original functionality and behavior. The changes therefore concern how the code is written and read, and the program is meant to keep doing what it did before.